The Yardi Matrix plugin for Claude includes five market and portfolio tools. In the real estate plugin's Claude marketplace listing, three of these names are written in lowercase and two have capitalized words, exactly as shown here:

```
market_analysis
portfolio_market_comparison
best_demonstrated_practice
Portfolio_Performance_Benchmark_Comparison
Rent_Growth_Submarket_Comparison
```